**Q: We went with `"drop_block"` so requests to Claude Fable 5.1 never fail on a thinking mismatch. That means there's nothing to log, right?**

There is still something to log. Preserved thinking in the Claude API checks each replayed thinking block against the system prompt, tools and earlier messages, and `prefix_mismatch_behavior` only decides how a mismatch shows up. With `"drop_block"` the request succeeds but loses the reasoning after the edit point, so log the `input_transformations` entries in the responses. With `"error"` the request fails, so log the 400 errors. Either choice needs a record of its effects, since a successful response under `"drop_block"` can still come from a conversation that lost its earlier reasoning.